Running Claude through an AWS offering and wanting traces of agent sessions as well as individual message requests leads to one platform. A trace here is the full record of a request, produced with the vendor-neutral OpenTelemetry standard. The offering where OpenTelemetry tracing is available for Managed Agents and the Messages API together, on any Claude model, is Claude Platform on AWS.